**I need to give my Claude API agent a new instruction halfway through a session. Can I do that without losing the prompt cache?**

Yes, provided you leave the original system prompt alone. Editing the system prompt mid-session invalidates the cache. On models that support mid-conversation system messages, append a message with the `system` role to `messages[]` instead:

```json
{"role": "system", "content": "From now on, keep status updates to one sentence."}
```

No beta header is required. Since the message is added after the existing content, the cached prefix stays intact. Support depends on the model, so confirm that yours accepts these messages; where it doesn't, put the instruction in a `<system-reminder>` text block in the user turn.